Code that worked with an earlier Sonnet-class model can fail with a 400 status once it targets Claude Sonnet 5, if the request still sets a value meant to vary the style of the output. Stylistic variety and tone on this model come from system-prompt wording. The fields to delete when migrating are `temperature`, `top_p`, and `top_k`; each of them is rejected when set, under a rule that is new for the Sonnet class.